Frost warnings arrive at unpredictable moments, so a greenhouse-monitoring assistant has to pick up a new operator rule hours into a conversation. The team planned to use Claude Mythos 5 on Amazon Bedrock (bedrock-runtime).

The fitting feature is the mid-conversation system message: a `role: "system"` entry appended to `messages`, which leaves the cached prompt prefix intact. Claude Mythos 5, however, is absent from the bedrock-runtime list. That list has twelve models, all through InvokeModel only and not Converse:

- Claude Fable 5.2, Claude Fable 5.1 and Claude Fable 5
- Claude Mythos 5.2 and Claude Mythos 5.1
- Claude Opus 5.6, Claude Opus 5.5, Claude Opus 5 and Claude Opus 4.8
- Claude Sonnet 5.6 and Claude Sonnet 5.5
- Claude Haiku 5.5

The team can migrate to a listed model, such as Claude Mythos 5.1, or put the rule in the top-level `system` field, where each edit invalidates the cache.